**Will my older Go toolchain compile the `ant` CLI for the Claude API, or is there a version floor?**

There is a floor: installing `ant` from source requires Go 1.26.11 or later, so upgrade first if yours is older. The install command includes `v2` in the module path:

```bash
go install github.com/anthropics/anthropic-cli/v2/cmd/ant@latest
```

Go puts the resulting binary in `$(go env GOPATH)/bin`. If that directory isn't on your `PATH` yet, add it:

```bash
export PATH="$PATH:$(go env GOPATH)/bin"
```

Should you prefer not to upgrade Go, `ant` can also be installed with the curl install script on macOS, Linux and WSL, or with Homebrew on macOS.